Silence from Claude in the middle of a spoken conversation has three things worth checking: whether your plan's usage limits are used up, whether exiting and re-entering restores it, and whether the internet connection is steady. Audio that stutters or drops points to a different list. Look at the connection, shut down apps that are consuming heavy system resources, and check the battery level, as processing speech draws more power than text does. These checks cover response problems in Claude's voice mode.